So that a US trial can use participants' Protected Health Information (PHI) for research and disclose it to the sponsor, to regulators and for safety reporting, each participant signs a HIPAA Authorization. Five things are stated in that document: which types of PHI are involved, who is allowed to use or disclose them, for what purpose, when the authorization expires (or that it does not), and that the participant can revoke it. The requirement appears in confidentiality subsection 10.3 of Anthropic's clinical-trial-protocol skill, in the anthropics/healthcare GitHub repository.